Two Haiku IDs, `claude-haiku-4-5-20251001` and `claude-haiku-5-5`, can have old tool results or earlier thinking cleared by the Claude API. Four Sonnet IDs can too: `claude-sonnet-4-6`, `claude-sonnet-5`, `claude-sonnet-5-5` and `claude-sonnet-5-6`. Opus contributes seven: `claude-opus-4-5-20251101`, `claude-opus-4-6`, `claude-opus-4-7`, `claude-opus-4-8`, `claude-opus-5`, `claude-opus-5-5` and `claude-opus-5-6`. The rest are `claude-mythos-preview`, `claude-mythos-5`, `claude-mythos-5-1`, `claude-mythos-5-2`, `claude-fable-5`, `claude-fable-5-1` and `claude-fable-5-2`. Together they form the supported model list for context editing, a feature in beta.